**Keys that keep their old values versus a refused settings request**

When a Claude Code mod returns a setting and it doesn't stick, the debug log (written with `--debug` or `--debug-file <path>`) separates two situations. In one, specific keys hold on to what the settings sources gave them, and a settings file is the place to set them; the log reads `settings.read: the merge never settles for <key>`. In the other, something refused Claude Code's request for settings altogether and needs tracking down; that appears as `settings.read: refused to the engine`.